A dedicated volume at `/workspace` belongs to every session of self-hosted Claude Managed Agents, whether the deployment uses Kubernetes or Docker Compose. `/workspace` is the working directory of the sandbox, the place where the agent keeps its files. The sandbox itself stops once the session is idle. When the session needs a sandbox again, the new one finds the files that the previous one left in the volume.